While reading through what an update would change for his team, a platform lead named Kenji noticed that the standard Opus model in Claude Code came with different terms than before. He preferred to leave everyone on the previous model until the team's January planning meeting.

In Claude Code 2.1.354 (December 21, 2026), the default Opus changed to one that requires data retention. The exception was an organization confirmed for zero data retention with that model.

The environment variable `ANTHROPIC_DEFAULT_OPUS_MODEL` is the way to stay on Opus 5.5. Kenji points it at that model's ID in the environment where Claude Code runs:

```bash
export ANTHROPIC_DEFAULT_OPUS_MODEL=claude-opus-5-5
```

With the variable set, his team's Opus remains Opus 5.5 instead of following the default that the release introduced.